Lukas wrote an error handler that looks for a detailed reason only when the status is 400. One morning his provisioning job for a sports analytics company got a 503 and logged nothing useful.

His job calls the Claude API's beta Create Workspace endpoint, `POST /v1/organizations/workspaces`. Most of its error codes do use HTTP 400, but four come with other statuses:

- `sandbox_egress_restricted`: HTTP 403
- `external_key_changed`: HTTP 409
- `authorization_check_unavailable`: HTTP 503
- `workspace_created_incomplete`: HTTP 503

All of these appear in `error.details.error_code` in the response body, the same place as the 400 codes. Lukas should check that field on 403, 409 and 503 responses too. Two different codes share 503, so the status alone doesn't separate `authorization_check_unavailable` from `workspace_created_incomplete`. The endpoint can also return the general HTTP errors.